**I put a WorktreeCreate hook in my repo's `.claude/settings.json`, turned on Worktree for an SSH session in Claude Desktop, and the hook never ran. Is that a bug?**

That's expected. Claude Desktop normally runs the remote host's `WorktreeCreate` hook to create the session's folder (version 18.57950.1 or later, Linux host), but it skips the hook in cases such as these:

* The hook comes from the project's `.claude/settings.json`, which is your situation.
* The device is configured through the Enterprise Admin Console.
* The Claude API is the inference provider.
* Code sessions receive `code` settings from a Claude apps gateway.

These are examples, so the list may not cover every case in which the hook is skipped.